**There's a plugin in my Claude Code list marked "Managed". I never installed it and I can't turn it off. Is something broken?**

Nothing is broken. The **Installed** tab of Claude Code's `/plugin` panel can include plugins at **Managed** scope, and those are ones your organization installed through managed settings. That is why one appears without any install on your part.

For a plugin at **Managed** scope, the tab doesn't let you enable it, disable it, or uninstall it. The usual controls, such as pressing **Space** to toggle a plugin or choosing **Uninstall** in its details menu, won't change a plugin that your organization installed this way.